**Troubleshooting: an agent was paused and its sessions stopped**

*Applies to:* self-hosted Claude Managed Agents with risk detection, the feature in which Claude reviews agent sessions for risky behavior.

**Symptom.** An agent is paused, and the sessions it had in progress are no longer running.

**Possible causes.** If automatic pause is on, the server pauses an agent once a check finds at least three high-risk sessions in 24 hours. Someone on your team can also pause a flagged agent manually. Stopping the running sessions is an expected effect of a pause.

**What to check.**

1. Open the findings for the agent. Each one states what the agent did, presents the evidence, and recommends a fix. Categories include prompt injection, sandbox escape, credential misuse, and data exfiltration.
2. Look at the risk levels. A high rating means the agent carried out a risky act, found a way to, or attempted it. A medium rating means an attempt was blocked. The pause threshold is defined on high-risk sessions, but medium ones deserve review too.
3. Weigh the evidence yourself. Risk detection can flag a session in error. It can also miss risky behavior, and very large sessions are skipped, so the findings may not be the full picture.

**Resolution.** An automatic pause does not expire. The agent stays paused until an administrator resumes it.

**Prevention.** Because a pause interrupts live work, study what risk detection flags for your agents before enabling automatic pause.